Two Claude models share one set of capabilities and differ in who may use them. One is Claude Fable 5.2, which is open to all customers. The other requires that the organization first be verified through one of Anthropic's verification programs, such as the Cyber Verification Program, and it is unavailable to everyone else. That restricted model is Claude Mythos 5.2, with the model ID `claude-mythos-5-2`.